**Recovering from a broken MCP response stream**

When an SSE response stream breaks on Streamable HTTP, a Model Context Protocol (MCP) client following specification revision 2026-07-28 cannot pick up where it left off. The request that was in flight is lost, and retrying means issuing a fresh request under a new request ID. Resuming the stream and redelivering messages stopped being available with SEP-2575, which took SSE event IDs and the `Last-Event-ID` header out of the transport.